A pull request at a cinema chain adds a seat-holding operation to an agent built on `claude-opus-5-6`. The reviewer sees plenty of explanatory text but has no checklist for judging whether it says the right things.

The text in question is the `description` of a custom tool, a user-defined operation in Claude Managed Agents (beta, header `managed-agents-2026-04-01`). A good one covers four points: what the tool does, when to use it and when not to, what each parameter means and how it affects the tool's behavior, and any important caveats or limitations.

Applied to the cinema, the four points might read:

```text
Holds seats for one screening. Use it after the customer picks a showtime, and not to complete a purchase. The count parameter sets how many adjacent seats are held. Wheelchair spaces cannot be held with this tool.
```

The reviewer can ask for whichever of the four is missing.